An open-source contributor at a hardware company uploads a change for review on a `googlesource.com` Gerrit host. His colleagues see the status of their GitHub pull requests in their Code sessions, but his change shows none. He tries signing in to Gerrit again, which doesn't help.

Claude Desktop on third-party (3P) itself reads the status of a Code session's pull requests, GitLab merge requests, and Gerrit changes. It reads a Gerrit change on a `googlesource.com` host without a sign-in, and only if the egress allowlist, `allowedEgressHosts`, allows the change's review host. That host has the form `<name>-review.googlesource.com`.

The fix belongs to his administrator, who adds that review host to `allowedEgressHosts`. The administrator also checks `disableNonessentialServices`, because setting it to `true` stops the Gerrit and GitLab reads. The list doesn't limit the reads from GitHub and GitLab.